**Do Postman's own engineers use Claude, or is it only something they ship to customers?**

Postman uses it internally too. Anthropic's case study on the company reports that Postman adopted Claude Code across its own engineering teams, where it is used for daily API collaboration and testing. That internal use sits alongside the customer-facing work: Claude models power Agent Mode, Postman's AI assistant for automating API workflows, and Postman released a Claude Code plugin, a Claude connector, and a Claude skill for developers who work in Claude Code or Claude.ai.